Before sprint planning, the lead engineer of a genomics pipeline assistant wants a checklist. Sequence alignment runs for many minutes, and the team would like to acknowledge Claude's request at once and deliver the alignment afterward. What must be in place first?

This pattern is called async tools on the Claude API, and the prerequisites are short:

- **A model that supports async tools.** The team should confirm that its chosen Claude model does.
- **A tool loop of its own.** The application's code answers each tool call, sends the first "still running" result, answers Claude's calls to the wait tool, and later sends the finished output.
- **A current client.** If requests go through the SDK or the CLI, it needs to be the latest version.

A project pinned to an older SDK release should therefore schedule the upgrade before it starts changing the loop.